Password protection on a website's files ensures that only authorized users can access confidential or private content. It also prevents that content from appearing in Claude outputs that rely on web search, and it applies to all content types. Timing matters when the material is already showing up in Claude: adding a password will eventually remove it from Claude's search results, so the removal is not immediate.